**Keyboard behavior on Cowork's delete and website cards**

In Cowork, pressing Enter doesn't delete a scheduled task, and pressing Tab on a website request lands on Deny before any other button. Deleting takes a click, and it comes with a warning that sessions started by the task may also be removed. On the website request, the main Allow button sits last. Claude Desktop v6.6395.0 made both changes on 2026-11-17, to the scheduled task deletion card and to website permission cards.